# Decision guide: which Claude API cost changes can your evidence clear?

Cost levers on the Claude API come in two kinds. Free wins (caching, token hygiene, batching) lower the bill without lowering output quality. Tradeoffs (budgets, effort, model choice, multi-model designs) give up intelligence for cost. What you can apply depends on the evidence available for the code path in question.

| Evidence for this path | Free win | Tradeoff |
|---|---|---|
| An eval covers it | Apply, then measure pass rate and cost per task | Apply, then measure pass rate and cost per task |
| An eval exists but misses this path | Measure on cost only, and say so | Leave as an unapplied proposal |
| No outcome check at all | Measure on cost only, gated by a manual before/after spot-check | Leave as an unapplied proposal |

**Covered paths.** If the eval shows money saved and accuracy lost, revert the lever and write down why. Such a change is not an optimization.

**Uncovered paths.** An eval says nothing about traffic it does not exercise, so a good score elsewhere cannot validate the lever.

**No check at all.** Reading a handful of real answers before and after is enough to gate a free win, and never enough to clear a tradeoff. An effort sweep is still worth running in cost-only form. It uses the same matrix without a pass-rate column and lays each task's outputs at each setting side by side, so a person can judge quality directly.

**Moving up a row.** An eval needs a way to judge each output, and the cheapest workable one is the right choice. Diff against golden answers, have a person score a short rubric, or automate a check that tests pass, JSON validates, or required fields are present. Use a model-graded judge only when nothing cheaper exists, and count it as API spend.